**I use Claude on Google Cloud (Anthropic managed). Where does the workspace ID go when I redact a memory version, and how do I authenticate?**

The workspace ID goes in the URL, along with your Google Cloud project. Authentication uses a bearer access token printed by `gcloud`. This is the beta redact call on Google Cloud (Anthropic managed):

```bash
curl https://claude.googleapis.com/v1/projects/$ANTHROPIC_GOOGLE_CLOUD_PROJECT/locations/global/workspaces/$ANTHROPIC_GOOGLE_CLOUD_WORKSPACE_ID/invoke/v1/memory_stores/$MEMORY_STORE_ID/memory_versions/$MEMORY_VERSION_ID/redact \
    -X POST \
    -H 'Content-Length: 0' \
    -H 'anthropic-version: 2026-10-21' \
    -H 'anthropic-beta: agent-memory-2026-07-22' \
    -H "Authorization: Bearer $(gcloud auth application-default print-access-token)"
```

The location in this URL is `global`, and the memory store path follows `/invoke`. The POST has no body, hence `Content-Length: 0`. Set `$MEMORY_STORE_ID` to the store's ID (`memstore_...`) and `$MEMORY_VERSION_ID` to the version you are redacting (`memver_...`).